**Matching on `line.result` in the Anthropic Rust SDK**

`line.result` on a result line from Claude's Message Batches API is a `MessageBatchResult` enum. A `match` names two variants, `Succeeded(result)` and `Errored(result)`, and ends with a catch-all arm for requests that were canceled or expired. In that last arm, `other.kind()` reports the kind. A succeeded message can still be refused or cut off, so its `stop_reason` needs a look.

```rust
match line.result {
    MessageBatchResult::Succeeded(result) => println!("{:?}", result.message.stop_reason),
    MessageBatchResult::Errored(result) => {
        eprintln!("{:?}", anthropic::ErrorEvent::from(&result.error).kind());
    }
    other => eprintln!("{}", other.kind()), // canceled or expired
}
```